# Lab exercise: three commands between a new key and Claude

In this exercise you have just created a key called `claude-wrap` in an Azure Key Vault named `contoso-kv`. The key is meant for CMEK, the customer-managed encryption key feature of Claude Platform and Claude Enterprise. Anthropic's application can't use the key yet, and the Azure CLI steps below change that.

**Part 1. Find the principal.** Anthropic's application appears in your Entra tenant as a service principal. Create it and keep the `id` field from the output:

```bash
az ad sp create --id 8635ae1a-3e5d-44e8-a4ed-e0f614466f87
```

That `id` is what replaces `<sp-object-id>` in Part 3.

**Part 2. Find the vault's resource ID.**

```bash
VAULT_ID=$(az keyvault show --name contoso-kv --query id -o tsv)
```

**Part 3. Assign the role.**

```bash
az role assignment create \
  --role "Key Vault Crypto Service Encryption User" \
  --assignee-object-id <sp-object-id> \
  --assignee-principal-type ServicePrincipal \
  --scope "${VAULT_ID}/keys/claude-wrap"
```

Check two things before running it. The assignee is named by its object ID, with the type `ServicePrincipal`. The scope ends in `/keys/claude-wrap`, so the grant covers this single key and not the vault around it.

**Part 4. Write down what comes next.** The Azure work ends here, and someone now has to register the key in Claude. Give that person the vault URI, the key name, and the tenant ID. Claude Platform and Claude Enterprise both ask for them in fields labeled **Vault URI**, **Key name**, and **Tenant ID**. The same dialog has a **Client ID** field, which is left blank. It also displays an **Organization tag**, and the key has to carry that tag before anyone clicks **Add**.